**Imports for the Go SDK tool runner**

*Q: Which packages do I import for the Claude tool runner in Go?*

The beta tool runner in the Anthropic Go SDK takes two SDK imports, both under the `/v2` module path:

```go
import (
    "github.com/anthropics/anthropic-sdk-go/v2"
    "github.com/anthropics/anthropic-sdk-go/v2/toolrunner"
)
```

The first path gives you the `anthropic` package, home of types such as `anthropic.BetaTool`, `anthropic.BetaToolRunnerParams` and `anthropic.BetaMessageNewParams`. The second gives you the `toolrunner` package, whose `toolrunner.NewBetaToolFromJSONSchema` function builds the tools that the runner executes. The tool runner itself, `BetaToolRunner`, automates the tool use loop. Add standard library packages as your code needs them: `context`, for instance, appears in both the tool handler signature and the `RunToCompletion` call.